**The no-merge-base fallback in ultrareview**

The no-merge-base fallback is what ultrareview, Claude Code's research preview cloud review (`/code-review ultra`), uses when your branch shares no history with the base branch or the repository has no base branch. It reviews every tracked file, needs a full clone, and enforces the same size limits as other reviews. It starts only if you confirm in the launch dialog or run the `claude ultrareview` subcommand yourself. In `claude -p`, or anywhere neither of those happens, ultrareview refuses, explains that every file would be covered, and points you to an interactive session.